A developer making a patent-search assistant has drafted a two-page message explaining how to divide work among parallel agents, and plans to inject it whenever a user enables thorough searching.

Anthropic's orchestration mode example for the Claude API keeps such messages deliberately brief. The mode is a session switch for default subagent fan-out, and its reminders, sent as mid-conversation system messages on models and platforms that support them, only flip the switch and direct the model to the description of the Workflow tool. Workflow is the tool that runs subtasks as parallel agents, and its description holds the heavyweight instructions. Two of the Python reminders show the size:

```python
MODE_REFRESH = "Orchestration mode is still on. Use the Workflow tool; see its standing consent section."
MODE_EXIT = (
    "Orchestration mode is off. The Workflow tool's standard opt-in rule applies again."
)
```

His two pages belong in the tool description.